Recent sent mail leaves the device for the configured model endpoint, each message accompanied by its first recipient's address, only after a fresh agreement from the user. One agreement permits one read, and consent is not remembered for later. A failed attempt does not retry on its own, and neither timers, new chats, user changes, nor add-in loads trigger a read. Claude for Outlook, the Outlook add-in of Claude for M365, follows these rules when it builds a user's writing style guide.